**As I understand it, the latency cookbook's authors kept batches from sharing a prompt cache during the desk_agent sweep. Correct? And did every attempt count?**

The first part is correct. In the sweep over the desk_agent eval in the Claude Cookbooks, every batch's system prompt opened with a one-line session label that changed each round, so batches didn't share a cache. That label also determined the batch's shuffled order. The notebook's `run_task()` does not add it. As for attempts, the authors ran each task once per setting in each round, in shuffled order, but excluded some, for example those whose first call found the cache cold. `results/README.md` lists the excluded attempts and counts them.